**`tags: {}` is ambiguous**

`{}` in a remote session's `tags` field is what the Claude Compliance API (Claude Enterprise) returns for an untagged session, but it doesn't prove that. It can also appear in cases such as a session in a project, one stored under a customer-managed encryption key, or one whose organization isn't eligible for tags. The transcript response always has `claude_project_id` as `null`, so use the list endpoint to check project membership.